**Exercises: Predict What Happens to the Endpoint**

Each scenario involves an HTTPS endpoint registered for Claude Managed Agents webhooks, the notifications that Anthropic POSTs on resource state changes. Decide whether the delivery is retried and whether the endpoint stays enabled.

1. A bug makes the handler fail on one unusual event, while all other events get `204`.
2. A new load balancer rule answers `302` to the webhook path.
3. A DNS edit points the hostname at a private address.
4. The service crashes and fails every delivery for a long, unbroken stretch.

**Solutions**

1. The event is retried, up to three attempts in all, with jittered exponential backoff of 5 to 120 seconds. The endpoint stays enabled, because each `2xx` resets the failure window and one flaky event cannot cause a disable.
2. Anthropic never follows redirects. The first attempt disables the endpoint with `auto-disabled: endpoint URL returned a redirect (3xx)`, and no retry follows, since a response that triggers auto-disable is never retried.
3. The URL resolves to a non-public IP at connect time, so the endpoint is disabled immediately with `auto-disabled: endpoint URL resolved to an invalid address`.
4. The endpoint is eventually disabled with `auto-disabled after sustained delivery failures`. What counts is the length of continuous failure, not the number of failed deliveries.

**Recovery for scenarios 2 to 4.** The quoted text is stored in the endpoint's `disabled_reason`, which identifies the trigger. After fixing the cause, reverse the disable from the Console under Manage -> Webhooks. Events emitted during the disabled period will not be sent again.